**Project assignment in usage and cost reports**

Project assignment in Claude Platform's Usage and Cost Analytics API (beta header `analytics-usage-cost-2026-08-24`) follows a basic rule: usage that's assigned to a project when it occurs stays in that project. Some usage can occur with no project assigned. There are two kinds:

- Usage in some sessions, such as a Cowork session started on claude.ai or a chat in Chat and Cowork unified.
- Usage from before a session was added to a project.

Chat and Cowork unified is the experience that brings Cowork's features into claude.ai chat.